The Plugins API, offered to Claude Enterprise organizations, does not manage the lifecycle of plugin marketplaces, the places that Plugins live in. It can list them through `GET /v1/organizations/plugin_marketplaces`, but three actions take place in claude.ai: creating a plugin marketplace, connecting one to a repository, and deleting one. None of those three is done through the Plugins API.